**How long does my schema stick around after a structured outputs call?**
*I'd understood that zero data retention meant nothing at all persists.*

For structured outputs, zero data retention (ZDR) eligibility is qualified, and the schema is the item that persists. Your prompts aren't stored, and neither are Claude's outputs. The JSON schema alone is cached, for up to 24 hours counted from its last use, so each reuse restarts that window.

Strict tool use, meaning `strict: true` on a tool, falls under the same terms because it runs on the same grammar pipeline. One more condition applies: there are restrictions for Covered Models, so check whether the model you call is one of them.